**Q: I'm new to the Zoom Video SDK for Web and it has a lot of features. Is there one recipe that works for all of them?**

Yes. The video-sdk/web skill in the Zoom plugin, which sits in the partner-built folder of Anthropic's knowledge-work-plugins repository, teaches a universal 5-step pattern:

1. Create the client.
2. Initialize the SDK.
3. Join the session.
4. Get the stream.
5. Use features and listen to events.

The skill names `concepts/sdk-architecture-pattern.md` as its master document and marks it "START HERE!" for anyone who wants to implement a specific feature. After reading it, the skill suggests moving to the Singleton Hierarchy to navigate to the feature and then to the API Reference for method signatures.